**Decision Guide: Inventory, Unproven, or Out of Scope**

Anthropic's Claude Security plugin includes an Early Reachability Audit, stage 2 of its attack-surface-analysis skill. These questions follow the audit's rules for placing a candidate code path.

**Is the path early against a boundary?** The boundaries are authentication, victim interaction and protocol state, and a path is early when it is reachable before one of them. One boundary suffices. A path early against none does not enter the inventory.

**Is it sensitive, complex, or both?** Sensitive means a defect there would be high-consequence; complex is a matter of recorded measures. At least one must hold, and the criteria go on record as evidence rather than impressions.

**Is it switched off by default?** That changes nothing. A configuration-gated branch is takeable, and a default is never grounds to prune. Record the options that must be set to reach the path.

**Can those options all be set at once?** The program must accept the whole option set simultaneously. If it rejects the combination, the path is unproven, not inventory.

**Is the code optional at compile time?** Include it when any shipped or supported build enables it, and note the build variant just as required options are noted.

**Has the path been traced?** The audit traces forward from each entry point and records the actual code path. File names, docs and configuration intent are never grounds for asserting reachability. When the trace cannot be completed, the item is unproven: it is left out of every claim and count, and it appears in a separate list together with whatever blocked the trace.